A firmware lead is preparing for a new thermostat. In Jira Cloud she needs an entry for the upcoming release, with its dates, and an entry for the Bluetooth part of the product with its own owner.

These are a version and a component. The Jira API reference in the jira-api skill of Anthropic's claude-tag-plugins repository gives a create call for each.

`POST /rest/api/3/version` creates the version. Its body has `projectId`, `name`, `description`, `startDate`, `releaseDate`, `released` and `archived`; the reference shows the last two as `false`.

`POST /rest/api/3/component` creates the component. Its body has `project`, `name`, `description`, `leadAccountId` and `assigneeType`.

The field naming the project differs: the version body uses `projectId`, while the component body uses `project`.